**Q: People keep mentioning "code mode" for MCP. What is it, and what's the catch?**

"Code mode" is another name for programmatic tool calling, a way for Model Context Protocol (MCP) clients to compose tool calls. The model doesn't call tools directly. It writes code that calls the tools, that code executes in a sandboxed environment, and only the final result comes back to the model. The gain is more efficient use of MCP tools and resources. The catch is the sandbox: the client has to implement a sandbox environment for the model's code to run in, so adopting the pattern means building that piece into your host application.